**Our pipeline re-saves JPEGs three times. Problem for Claude?**

*The phone compresses, our upload service compresses again, then a worker does it once more before calling the Claude Messages API.*

It can be. Lossy formats such as JPEG and WebP in lossy mode make requests smaller, which can lower latency. The cost is compression artifacts that can degrade how well Claude models interpret the picture, and repeated compression passes like yours are where the risk is highest. Heavy JPEG compression, for instance, can leave text difficult to read.

Don't judge by the original photo. Capture the image that your worker actually puts in the API request, open it, and check that the details your task depends on survived. Adjust the compression settings if they didn't.